The self-hosted Agent Proxy lets Claude Code sessions reach some hosts that no Claude Tag bundle allows. The Anthropic hosts allowed by default are an example. Depending on your organization and the kind of session, they include the Artifact host `*.frame.claudeusercontent.com`, the Claude Code documentation at `code.claude.com`, and `GET` and `HEAD` requests over HTTPS to `claude.com/docs`, `claude.com/blog` and `claude.com/resources/articles`. Omitting a host from every bundle therefore doesn't always block it.